**Will a different API version make a prefill work again?**

Changing the API version has no effect on whether the Claude Messages API takes a request whose last message is a developer-written `assistant` turn, known as a prefill. The model alone settles it. A 400 error comes back from every model outside the group that supports the technique, and there the fix is to end `messages` with a `user` message and pick a prefill alternative. The supporting group is Claude 4.5 and earlier. Even within it, a model retired on your platform rejects all requests, prefilled or not.